**Bearer token or `x-api-key`: which one goes out?**

In a shell that holds both a key and a token, the preserved-thinking probe for the Claude API authenticates with just the bearer token. That token comes from `ANTHROPIC_AUTH_TOKEN`. The `x-api-key` header, filled from `ANTHROPIC_API_KEY`, is the option that applies when no token is set. Both routes lead to the first-party `/v1/messages` endpoint, the only one supported by `drop_block_probe.py`, the Python script that tests whether edited history invalidates `thinking` blocks on models such as Claude Haiku 5.5.